**Q: Three flows under `.claude/hillclimb/`: support bot, summarizer, classifier. One landing page for all of them?**

Yes, as long as the full report viewer is on disk. In the claude-api skill's `/claude-api hillclimb` workflow, each flow keeps its own directory and its own `report.html`. When several flows run in parallel, pass `--index` and the parent directory to the full builder:

```
node shared/evals/report/build-report.mjs --index .claude/hillclimb/
```

The script path is relative to the skill's base directory, and `bun` can stand in for `node`. The command writes an `index.html` with a link to every child flow's report. This option belongs to the full viewer only, so a setup that has just `build-report-lite.mjs` cannot generate the index this way.